**Pointing at directories from skills and plugin sources**

A skill that needs to refer to its own directory from within SKILL.md can write the variable `${CLAUDE_SKILL_DIR}`. A plugin that lives in a subdirectory of a git repo can be pointed to with the source type `git-subdir`. Claude Code 2.1.69 was the release that introduced the variable and the plugin source type.